**Claude issued a desktop call, a browser call, and another desktop call in one turn. The first one errored. Which of the others run?**

The browser call runs and the second desktop call is skipped. When the beta browser and computer toolsets share a tool runner in the Claude Python or TypeScript SDK, skipping is scoped by toolset: after a call fails, the runner drops only the later calls in that turn that belong to the same toolset. A `computer` failure therefore leaves that turn's `browser` calls alone. The rule works the other way around as well, so a failed `browser` call skips the turn's later `browser` calls while its `computer` calls proceed.